# How to run cache diagnostics across a multi-turn conversation in Python

Prompt caching on the Claude API reuses the beginning of a prompt only when it is byte-for-byte identical to a recent request. Cache diagnostics compares two requests and reports where they diverged. It is stable on the Claude API and on Claude Models on Google Cloud (Anthropic managed), and `claude-opus-5-6` is one of the supported models.

To get a comparison on each turn, keep the newest response `id` in a variable and send it as `diagnostics.previous_message_id`. The variable starts as `None` (JSON `null`), which opts the first request in even though it has no predecessor.

```python
client = anthropic.Anthropic()

SYSTEM = "You are an AI assistant analyzing a large document. <document>...</document>"

messages = []
prev_id = None

for turn, user_message in enumerate(
    ["Summarize section 1.", "Now section 2.", "Now section 3."]
):
    messages.append({"role": "user", "content": user_message})

    response = client.beta.messages.create(
        model="claude-opus-5-6",
        max_tokens=1024,
        cache_control={"type": "ephemeral"},
        system=SYSTEM,
        messages=messages,
        diagnostics={"previous_message_id": prev_id},
    )

    if (
        response.diagnostics is not None
        and response.diagnostics.cache_miss_reason is not None
    ):
        print(
            f"Turn {turn + 1} cache_miss_reason: {response.diagnostics.cache_miss_reason.type}"
        )

    messages.append({"role": "assistant", "content": response.content})
    prev_id = response.id
```

The two `None` checks match the three values that `diagnostics` can take on the response `Message`:

1. `null`. The request left out the `diagnostics` object, or `previous_message_id` was `null`, or nothing diverged before the last cache breakpoint. Turn 1 of this loop always lands here.
2. `{"cache_miss_reason": null}`. The API had not finished comparing when it serialized the response, which can happen if the response starts very quickly. The result is inconclusive, so look at the following turn.
3. `{"cache_miss_reason": {...}}`. A reason is attached, and only now does `.type` exist to be printed.